**We recently left release 0.16.0 of self-hosted Claude Managed Agents and might want it back. Does taking GKE to 1.36 for the sandbox API change affect that option?**

Yes, it removes the option. Rolling back to release 0.16.0 or earlier requires GKE 1.35, and GKE can't return to 1.35 after the upgrade.

The move from the Agent Sandbox add-on's `v1alpha1` API to `v1beta1` begins by bringing a cluster that is earlier than 1.36.3-gke.1767000 up to that version or a later 1.36 version, so the point of no return is the first step. If you haven't decided yet, hold GKE's automatic upgrades with a maintenance exclusion (`no_minor_upgrades` on 1.35), and start the move once you're sure that you'll keep the newer release.